**Q: Am I correct that the Claude for Financial Advisors pre-meeting skill won't label a client's drift or concentration number as good or bad?**

Correct. The skill's rule is that no figure goes in bare anywhere in the prep doc. Each risk, scenario, drift, allocation or concentration figure is paired with the household's own reference: its IPS (investment policy statement) band, its assigned model's risk profile, or a stated tolerance already pulled from meeting notes in that run. The figure is framed strictly as within or outside that reference, never as good or bad. When none of the three is on file, the doc says "no stated reference on file", and Claude neither invents a reference nor drops the figure.